Decades of conflicting land-survey records need reconciling, and a mapping nonprofit wants an agent that can work through them over hundreds of dependent steps. Its volunteer developer has already tested a Claude Opus model at higher effort, found the results short of the bar, and is now drafting an email asking for special access to something made for this kind of job.

The email is unnecessary. Claude Fable 5.2 is built for demanding reasoning and long-horizon agentic work, meaning tasks in which an agent pursues a goal across many steps. Every customer on the Claude API can use it. The developer selects it by its model ID:

```
claude-fable-5-2
```

That all-customers availability describes the Claude API, so a deployment on another platform should confirm availability there separately.